A school's IT coordinator finds that the staff portal looks fine on office monitors but breaks on narrower screens, and he wants to know what to look for in the styles.

Anthropic's article "Build responsive web layouts" explains that layouts break when fixed-width elements, inflexible grid configurations or rigid container constraints can't adapt to narrower screens. It names three common culprits:

- containers with fixed pixel widths instead of `max-width` values
- CSS Grid configurations using `repeat()` with fixed pixel columns
- absolute positioning that assumes specific viewport dimensions

Claude Code, a command-line tool, can analyze stylesheets to identify these patterns, according to the article. It can also suggest fluid alternatives, such as `max-width` with percentage-based constraints, or `auto-fit` Grid columns with `minmax()` functions.